While reviewing usage for a driving-theory quiz app, a developer sees that a one-letter reply from `claude-opus-5-6` counted 31 output tokens. The reasoning field looks blank, so she suspects a billing mistake. The content was:

```json
[
  {"type": "thinking", "thinking": "", "signature": "EosnCkYICxIMMb3LzNrMu..."},
  {"type": "text", "text": "C"}
]
```

The count is correct. In the Claude Messages API, the `thinking` field of a `thinking` block is empty when the request hasn't asked for a summary of the thinking. The thinking is billed as output regardless, which is how `output_tokens` reached 31 for the letter `C`. This model has thinking on by default.

To spend fewer tokens on such answers, she sets a lower effort level. If she wants text in the `thinking` field, the request has to ask for a summary.